The build for a meeting-notes summarizer fails on one line. Its developer called Claude from TypeScript, took the first item of the reply and read its text with `response.content[0].text`, and the compiler rejects it. She is tempted to cast the value to `any`.

The error comes from how the Claude API TypeScript SDK types a reply. `response.content` is `ContentBlock[]`, a discriminated union: each block has a `type` field that says which kind of block it is. TypeScript will not allow `.text` until the code has narrowed the block by `.type`. A loop with a type check does that:

```typescript
for (const block of response.content) {
  if (block.type === "text") {
    console.log(block.text);
  }
}
```

Inside the `if`, the compiler knows that the block is a text block, so `block.text` compiles with no cast and the summary prints.